The second of the two metadata edits for OAuth through a Claude Enterprise MCP tunnel happens on the MCP server, which has to name the authorization server by its new `issuer`. Copy that value exactly, with its path if it has one:

```json
{"resource": "https://docs.abc123.tunnel.anthropic.com/mcp", "authorization_servers": ["https://auth.abc123.tunnel.anthropic.com"]}
```

In the split metadata method, where documents carry tunnel hostnames for Claude, this value sits in `authorization_servers` of `/.well-known/oauth-protected-resource`.